**How do I fetch one specific vault from the Claude API?**

*I have a vault ID from my Managed Agents setup and just want to look at that one vault. Which endpoint?*

Use the Retrieve a Vault endpoint, which is part of the Claude API beta: `GET /v1/vaults/{vault_id}`. The vault's ID goes into the URL path, and the call returns that single vault. A vault, in Claude Managed Agents, holds credentials that agents use while a session runs.

```bash
curl https://api.anthropic.com/v1/vaults/$VAULT_ID \
    -H 'anthropic-version: 2026-10-21' \
    -H 'anthropic-beta: managed-agents-2026-04-01' \
    -H "Authorization: Bearer $ANTHROPIC_API_KEY"
```

The method is GET, and a successful request comes back with status 200 and the vault as JSON.